Building a stage schedule for a music festival now costs more tokens than the organizers' developer expected, and the schedules are no better for it. The Claude Opus 5 prompt, inherited from earlier work, contains these lines:

```text
Include a final verification step for any non-trivial task.
Use a subagent to verify.
Double-check your answer.
Re-verify before responding.
```

All four should be deleted. Claude Opus 5 verifies its own work without being told to, and it catches and fixes its own mistakes well without prompting. Instructions to verify or re-check compound with that behavior. The outcome is over-verification: added cost without improved results. Removing explicit verification instructions from a Claude Opus 5 prompt reduces wasted tokens with no loss in quality, so the developer strips these lines and keeps the description of the scheduling task itself.